**Enabling citations halfway through a conversation**

An application deep into a cached Claude API conversation switches citations on for one question. The next request can still use the tools cache, but the cached system prompt and message history are invalidated. Of the three prompt-cache tiers (tools, system, messages), only the first survives. The citations toggle shares this footprint with three other changes: the web-search toggle, a different `speed` value, and new system prompt content.